**Request accepted my spelling, but my parser can't find the tag**

*I grouped a Usage and Cost Analytics API report by `Cost_Code` and got rows back, yet looking up `Cost_Code` in each row finds nothing. What's going on?*

Report requests ignore case in project tag keys, so `Cost_Code` can match a key stored as `cost_code`. Rows, however, show the key as it's stored, whatever spelling you sent. Your code has to read the value using the stored key. With an Enterprise Admin API key that has the `read:project_tags` scope, you can list your tag keys as they're stored.

Values follow the opposite rule: they're case-sensitive in a report request, so `cc-4410` and `CC-4410` aren't the same filter. Project tag reports are in beta under the header `analytics-usage-cost-2026-08-24`.